Stopping every model call on Claude Platform on AWS takes an IAM deny on two actions. If a policy blocks only synchronous inference, batch creation is left unblocked, and a policy that blocks only batches leaves synchronous requests unblocked. Synchronous calls and batch submissions are governed independently, by `CreateInference` and `CreateBatchInference` respectively, so the deny has to name the pair.